**Ways to identify a GitHub pull request for cloud review**

A pull request on `github.com` can be named to Claude Code in four forms: the bare number `1234`, `#1234`, `PR 1234`, or its URL pasted in. The URL form works only when the link points to the repository in the current directory. Any of these, placed after the command, switches ultrareview (Claude Code's multi-agent cloud review, in research preview) from the local branch to the pull request:

```text
/code-review ultra 1234
```